Putting the address into a user message is the remedy when an agent on self-hosted Claude Managed Agents can't open a URL it has plainly seen. A typical case is a changelog link that sits in a file and nowhere else. The same happens with links found only in the system prompt or only in the result of an MCP tool. The restriction belongs to `web_fetch`, which accepts URLs from certain origins only.